A platform team maintains deployment helpers in Go, Java, C# and PHP, and wants each to let Claude request shell commands. Their Python prototype declared the capability with a plain dictionary, and they need the equivalent in the other four languages.

The Claude API's bash tool (type `bash_20250124`, name `bash`) has a typed declaration in each of these SDKs.

Go:
```go
anthropic.ToolUnionParam{OfBashTool20250124: &anthropic.ToolBash20250124Param{}}
```

Java, with the class from `com.anthropic.models.messages`:
```java
.addTool(ToolBash20250124.builder().build())
```

C#, with the class from `Anthropic.Models.Messages`:
```csharp
Tools = [new ToolBash20250124()]
```

PHP:
```php
tools: [new \Anthropic\Messages\ToolBash20250124()]
```

None of the four takes an input schema, because the bash tool's schema is built into the model. Each helper runs the requested commands itself and returns the output to Claude in a `tool_result`.